Teams that fetch skills with their own script for a self-hosted Claude Managed Agents (beta) sandbox take on one extra chore, which is marking the skills' executables as runnable. The prebuilt workers handle this already, since both the `ant` CLI worker and the SDK workers apply the permissions recorded in the bundle as they unpack it. The permissions matter because an agent can run such programs directly. Downloaded skills sit in a per-skill folder beneath the working directory, `<workdir>/skills/<name>/`.